Nadia's settings panel shows the same controls for every model, including an effort slider with five stops. She wants each control to appear only when the selected model supports it, without maintaining a table herself.

`ModelInfo`, the TypeScript Claude Agent SDK's type for an available model, has five optional capability fields:

| Field | What it reports |
| - | - |
| `supportsEffort` | Whether the model supports effort levels |
| `supportedEffortLevels` | Accepted levels, from `"low"`, `"medium"`, `"high"`, `"xhigh"`, `"max"` |
| `supportsAdaptiveThinking` | Support for adaptive thinking, where Claude decides when and how much to think |
| `supportsFastMode` | Support for fast mode |
| `supportsAutoMode` | Support for auto mode |

```typescript
function controls(m: ModelInfo) {
  return {
    effort: m.supportsEffort ? m.supportedEffortLevels ?? [] : [],
    adaptiveThinking: m.supportsAdaptiveThinking === true,
    fast: m.supportsFastMode === true,
    auto: m.supportsAutoMode === true,
  };
}
```

Any of the five can be `undefined`, so her code handles missing values.